Access to organization-owned plugins in Claude Enterprise can be configured at two levels: once for every plugin in a marketplace, or plugin by plugin. The marketplace-wide default is set with `POST /v1/organizations/plugin_marketplaces/{marketplace_id}`. For an individual plugin, `POST /v1/organizations/plugins/{plugin_id}/installation_settings/{target}` sets the rule for the entire organization or for a single group, and sending `DELETE` to that path takes the rule away. The Plugins API calls these rules installation settings.